**`chat_cowork_unified_metrics` in List User Activity**

`chat_cowork_unified_metrics` is an optional field holding activity recorded while a member had Chat and Cowork unified turned on. Chat and Cowork unified means Cowork's features inside claude.ai chat. The field has two parts: `chat` for chat activity and `sessions` for Cowork activity. Where Chat and Cowork unified is not available, the response omits the field. It belongs to rows from List User Activity (`GET /v1/organizations/analytics/users`), a beta Claude API endpoint for Claude Enterprise plans that needs the `read:analytics` scope.